**Q: I keep seeing "eligibility list" under user profiles in the Claude API. I assumed it was a list I build myself, of customers I allow to use my app. Is that right?**

No, you don't decide what is on it. Anthropic does. A version of an eligibility list contains the organizations that Anthropic has determined meet the definition in one of its policies. In the Claude API that version is represented by a `BetaEligibilityList` object.

You read one with the beta endpoint `GET /v1/user_profiles/eligibility_lists/{eligibility_list_id}`, which only platforms that Anthropic has approved for this can call. A sample response includes a `policy` field, with the value `"efs_edc_20261119"`.